A developer whose project calls an older Claude Opus model, for instance through Claude in Amazon Bedrock on the `bedrock-mantle` endpoint, can hand the migration to Claude Code instead of editing the code manually. The request is one line entered in Claude Code, and it begins with the `/claude-api` command:

```text
/claude-api migrate this project to the latest Claude Opus model
```